**`otlpHeadersHelper` in SSH remote sessions**

`otlpHeadersHelper` supplies headers for OpenTelemetry export in Claude Desktop. In an SSH remote session, Claude Code runs on the remote host, but the helper does not: it runs on the user's device when the session starts. The headers that it produces at that moment are the ones the remote session keeps for its whole lifetime.